**Which calls store and fetch the dashboard data in Claude for Manufacturing?**

Both jobs use the `ArtifactData` tool. To write a record, a skill uses the action `set`, which overwrites by key, or `batch` when it has several records to write. These writes are made against the dashboard's URL. To read history for trends, the skill uses the action `query` or `list` on the collection. The collections are `pulse_days` for the Operations Command Center dashboard and `ncrs` for the Quality Register dashboard.